An uploading key that holds only `write:plugins` cannot verify what a failed upload left behind in the Claude Plugins API, because the verification consists of reads and needs a read scope too. Verifying matters: a blind resend of a plugin or version upload may store identical files a second time, and there is no deleting one version on its own. Begin with the failed response to judge whether anything was stored. The API gives no header-based protection here, since none of its endpoints accepts an `Idempotency-Key`.